**Our device is Class II, so I assume Anthropic's clinical-trial-protocol skill will automatically treat it as non-significant risk. True?**

No. According to the skill's Section 10.6 safety oversight guidance, a Class II device may be either significant risk (SR) or non-significant risk (NSR), so the class alone does not settle it. The guidance describes Class III devices as usually SR and requiring premarket approval (PMA), and Class I devices as usually exempt unless they are SR. For a device on the 510(k) pathway, it has the protocol leverage the safety data of the predicate device and justify that the study device has a similar safety profile.